**Q: A Claude model missed the score we need. Is there a checklist to run before approving a pricier one?**

Claude Academy's Introduction to Evals course gives a five-step, prompt-first workflow for a model that misses its accuracy floor, the minimum eval score you require before using it:

1. Read the failed cases and find what they share.
2. Choose fixes for the unsupported answers, meaning answers the document doesn't back up.
3. Write the changes into the prompt.
4. Rerun the same cases on the same models.
5. Check every column of the results, then decide on an upgrade.

In the course's August 2026 demo, step 4 meant rerunning all 50 cases on Claude Haiku 4.5, Claude Sonnet 5 and Claude Opus 5.